A tutoring site has a "repair my script" button. A learner's `primes.py` refuses to run because of a syntax error, and the developer wants the file corrected on disk instead of advice that the learner must copy by hand.

The Claude API's text editor tool (type `text_editor_20250728`, name `str_replace_based_edit_tool`) lets Claude read first and then edit. In a worked example, `claude-opus-5-6` is told that `primes.py` has a syntax error. It first issues the `view` command, and the application returns the file's contents:

```json
{"command": "view", "path": "primes.py"}
```

The model then spots a `for` loop with no closing colon and issues `str_replace`, which swaps an exact string for a new one. The fix amounts to this `input`:

```json
{
  "command": "str_replace",
  "path": "primes.py",
  "old_str": "for num in range(2, limit + 1)",
  "new_str": "for num in range(2, limit + 1):"
}
```

The site applies the replacement and reports the result to Claude.